Sequential workflows, in which agents follow a predetermined execution path, are recommended by Anthropic's "Building Effective AI Agents" guide when a task can be cleanly decomposed into fixed subtasks. The main goal is to trade latency for higher accuracy by making each AI call an easier, more focused task. The guide advises the pattern when the availability and performance characteristics of every agent in the pipeline are understood, and when failures or delays in one agent's processing are tolerable for overall task completion.